**Q: I'm new to this, and the Android Zoom skill has a pile of supporting files. Which do I open first?**

Open `android.md`. The `zoom-meeting-sdk-android` skill in the partner-built Zoom plugin (anthropics/knowledge-work-plugins) gives a numbered "Start Here" list:

1. `android.md`
2. `concepts/lifecycle-workflow.md`
3. `concepts/architecture.md`
4. `examples/join-start-pattern.md`
5. `scenarios/high-level-scenarios.md`
6. `references/android-reference-map.md`
7. `references/environment-variables.md`
8. `references/versioning-and-compatibility.md`
9. `troubleshooting/common-issues.md`

After `android.md` come two concept files on the lifecycle workflow and architecture, then an example of the join/start pattern and the high-level scenarios. Three references follow, covering the Android reference map, environment variables, and versioning and compatibility. Common troubleshooting issues come last.